**`BetaManagedAgentsSessionAsyncToolsParamsUnion` and `OfEnabled`**

`anthropic.BetaManagedAgentsSessionAsyncToolsParamsUnion` is the type of the `AsyncTools` field in `anthropic.BetaSessionNewParams`, the parameters for creating a Claude Managed Agents session with the beta Go SDK. Setting its `OfEnabled` variant to a pointer to an empty `anthropic.BetaManagedAgentsSessionAsyncToolsEnabledParams` struct enables async tools for the new session. The field sits beside `Agent`, `EnvironmentID` and `Resources`.

```go
AsyncTools: anthropic.BetaManagedAgentsSessionAsyncToolsParamsUnion{
    OfEnabled: &anthropic.BetaManagedAgentsSessionAsyncToolsEnabledParams{},
},
```